**Self-service commands as the goal of documentation**

A lighter support burden and a better user experience are the two results claimed for Claude Code slash commands that are documented well. The reasoning is that good documentation makes a command self-service. This position is stated at the close of `documentation-patterns.md`, a reference file of the command-development skill in the plugin-dev plugin, which is kept in the GitHub repository anthropics/claude-plugins-official.